**Claude Academy's `api-policy.sh` hook for Claude Code does a `cd` before running its check. Why, and which path does the check script receive?**

An endpoint file can be in the repo or in a worktree, so the hook first moves into the checkout that holds the edited file. The variable `$file` is the edited path, read from `.tool_input.file_path`.

```bash
cd "${file%/claims-api/routes/*}" || exit 2
"$CLAUDE_PROJECT_DIR"/scripts/check-endpoints.sh "${file#"$PWD"/}"
```

The first expansion cuts the `/claims-api/routes/` part off the end of the path, leaving the checkout directory, and the hook exits with code 2 if the `cd` fails. The second expansion removes the current directory from the front, so the script gets a relative path. The script itself, `scripts/check-endpoints.sh`, is taken from the project directory through `$CLAUDE_PROJECT_DIR`.